`procedure-coding` is a skill in Anthropic's anthropics/healthcare GitHub repository, found at `plugins/healthcare/skills/procedure-coding`. It directs Claude to read the clinical documentation for one encounter and assign CPT and HCPCS Level II procedure codes the way a professional coder builds the claim. The skill is meant for requests such as "code this encounter for procedures", "what CPT codes apply", "assign HCPCS codes" or "code this op note". It also applies whenever visit notes or operative reports need to be turned into claim-ready procedure codes.